**Default port 8080 in the Zoom plugin's Rivet example**

8080 is the port on which the minimal Rivet Team Chat app from the Zoom plugin listens when nothing else is configured. That plugin is a partner-built part of Anthropic's knowledge-work-plugins repository. To run on another port, a developer sets an environment variable, and the expression passed as `port` to the `TeamChatClient` constructor uses that value instead. The variable is called `RIVET_PORT`.

```javascript
new TeamChatClient({
  // credentials and installerOptions as usual
  port: Number(process.env.RIVET_PORT || 8080),
});
```